At a university, the head of staff development wants to assess how capable administrative teams have become with AI. He could ask dozens of questions and would rather sort them under a few headings first.

Anthropic names three such headings on the page for its webinar "Measuring AI Fluency at Your Organization." Among the things attendees would learn, the page lists "a simple framework for measuring it - mindsets, access, and task success." The thing being measured is AI Fluency, which concerns whether people are actually getting good at AI. A framework is offered because, in Anthropic's description, seat counts and logins do not reveal that. The three parts are therefore mindsets first, access second and task success third, in the order Anthropic lists them. The webinar was scheduled for October 13, 2026, with Kristen Swanson, Head of AI Fluency at Anthropic, as a featured speaker.